**Q: Which legal tasks does Claude handle inside SuperLawyer?**

Anthropic's case study on Law&Company lists five areas of legal work where SuperLawyer, the company's AI legal assistant in South Korea, uses Claude:

- Legal research and precedent analysis
- Document drafting and creation
- Case law summarization
- Document-based conversation
- Regulatory compliance checking

These match Law&Company's stated goal for the product, which was to automate routine document work so that legal professionals could focus on high-value tasks without giving up the precision that legal services require.